An operations lead at a logistics company learns about API activity only when finance forwards a bill. She has started asking each engineer to report by chat what their scripts ran that week, and the answers are patchy.

The Claude Console already has two pages for watching what Claude API keys are doing: the Logs page at platform.claude.com/logs and the Usage page at platform.claude.com/usage. Anthropic recommends reviewing both regularly as part of keeping keys secure. Because anyone who obtains and uses a Claude API key incurs charges on the owner's account, close monitoring matters. She can replace the chat round-up with a recurring check of those two Console pages and follow up with her engineers on any activity that nobody recognizes.